Ingrid pushed her Claude Code policy file to every laptop at a health-tech company and assumed the job was done. Then a developer mentioned plans to run work in the cloud rather than on his machine. The company has the unified HIPAA configuration, a Claude Enterprise setting for organizations that handle protected health information under a Business Associate Agreement (BAA) with Anthropic.

Managed settings deployed to computers don't reach Claude Code cloud sessions. An Owner should set the policy for those sessions in server-managed settings and include the keys from the managed settings file, such as `forceLoginMethod`, `forceLoginOrgUUID`, `allowedProviders`, and `cleanupPeriodDays`.

Applying the unified configuration doesn't turn on cloud sessions. The BAA covers them only after it is applied and an Owner has the feature turned on. Under the earlier HIPAA configuration, cloud sessions aren't available.